**`tool_result_max_chars` and `tool_use_input_max_chars`**

These two query parameters of the Claude Compliance API's Get chat messages endpoint limit tool content. `tool_result_max_chars` caps the characters returned per tool-result text item, and `tool_use_input_max_chars` caps the JSON-encoded tool input per `tool_use` block. Both default to 10000. Longer content is shortened and the block's `truncated` field is set. Passing -1 disables the limit and requests full content, subject to any server-side maximum the endpoint enforces.

```
GET /v1/compliance/apps/chats/claude_chat_abc123/messages?tool_result_max_chars=-1&tool_use_input_max_chars=-1
```